A landscaping company has two accounting systems connected, Xero and QuickBooks. Its owner, Tomás, asks which one his business summary will count when it adds up the totals.

In the business-pulse skill of Anthropic's small-business plugin, Tomás makes that choice. Business-pulse produces a one-page snapshot of a business, and its Cash & Finance section can be fed by any of five ledgers: MYOB, NetSuite, QuickBooks, Xero or Zoho Books. The skill treats the five as peers and points to the shared file `../../shared/connector-neutrality.md` for that rule.

When two ledgers are connected, the owner names one as the source of record for totals. Tomás could name Xero, for example, and the snapshot would use Xero for its totals. A business on MYOB, NetSuite or Zoho Books feeds the same section.